Defining a ready-made project in Claude Desktop on 3P takes two required strings: an identifier and the label that users see in their project list. The identifier, `id`, must be unique in the list and use only lowercase letters, digits and hyphens, and a new ID creates a new project. The label is `name`. A short user-facing `description` and `instructions` for Claude can be added but are optional. A minimal entry looks like this:

```json
{ "id": "team-2-planning", "name": "Team 2 planning" }
```

Such objects make up the array value of the `managedProjects` key.